A Telegram post carrying an image, document, media album or attachment raises questions of its own: how to caption it clearly, what order the assets go in, what accessible context to give, what rights apply, and how to handle attachments safely. Briefs that address these points are prepared by a skill in the Claude marketplace plugin Telegram Posts Skills - Automations.app, listed as `telegram-media-post-brief`.